**Credential-injecting proxy for Claude Code and Agent SDK agents**

A credential-injecting proxy is a proxy that runs outside the agent's environment and adds an API key to requests as they pass through. With it in place, a Claude Code or Agent SDK agent can still make API calls, yet the key itself is never visible to the agent. It replaces the simpler approach of handing the agent the key directly. Multi-tenant deployments and deployments that process untrusted content are the cases where this pattern is useful.